Refusals, harness or serving errors, and timeouts all score zero on an eval, exactly as a genuine capability miss does. Rolled into one rate, they can't be told apart, and the reader can't see how often the Claude-powered app truly fell short. When the causes are mixed, counting each kind separately restores that information. The final report of `/claude-api hillclimb` presents those counts as its failure taxonomy.